# How to handle browser error pages during Claude for Government sign-in from Claude Desktop

Claude Desktop opens sign-in in the computer's default browser. Two error pages can appear there, and each has its own procedure.

## A connection error

Firefox shows "Secure Connection Failed" with `PR_CONNECT_RESET_ERROR`, and Chrome shows `ERR_CONNECTION_RESET`, in place of Claude for Government or its sign-in page. A web filter, firewall, or proxy reset the connection, either on the agency's network or on the Claude for Government side.

1. Try the address in another browser on the same computer. If it opens, check the first browser's proxy and DNS settings.
2. Otherwise, open the address from outside the agency's network, for example on a phone using cellular data.
3. If the phone shows a web page rather than a connection error, have the network team allow the host in that address and the other hosts required for network access.
4. If the phone also fails, or the team finds no block, contact your Anthropic representative. Provide the address, the time and time zone of the error, and the network's public IP addresses.

## A Microsoft page titled "You cannot access this right now"

Microsoft Entra ID displays this page when one of the agency's Conditional Access policies blocks the sign-in, such as a policy limiting browsers, devices, or locations. It sometimes appears in one browser and not another. Because the refusal occurs before the sign-in reaches Claude for Government, no setting in the app or the portal changes it.

1. Ask the identity team to locate the failed sign-in in the identity provider's sign-in logs.
2. Adjust the policy, or have the user sign in from a browser or device that the policy allows.